A ticket lands on Emeka's board at a patent-search company: find out what Claude Mythos 5 offers, what differs in the API, and how its availability was staged. He tries guessing web addresses with "mythos" in them and gets nowhere.

The Claude Platform page he wants carries another model's name. "Introducing Claude Fable 5" covers Claude Fable 5 and Claude Mythos 5 together, giving capabilities, API changes and availability stages for both. A fetch returns Markdown because the URL ends in `.md`:

```bash
curl https://platform.claude.com/docs/en/about-claude/models/introducing-claude-fable-5.md
```

The version number matters when he picks the link. This page concerns Claude Fable 5 and Claude Mythos 5, whereas Claude Fable 5.2 and Claude Mythos 5.2 have their capabilities, API changes and availability on a separate page, "What's New in Claude Fable 5.2".